**ID fields in `ServiceAccountRemoveResponse`**

`ServiceAccountRemoveResponse`, the Claude API object for removing a service account from a workspace, carries two tagged IDs, meaning IDs that begin with a prefix for their kind. `service_account_id` is the service account ID named in the delete request and has the form `svac_...`. `workspace_id` is the workspace ID named in that request and has the form `wrkspc_...`. The delete request itself is:

```
DELETE /v1/organizations/workspaces/{workspace_id}/service_accounts/{service_account_id}
```